**Q: What's the monthly and quarterly upkeep once a project planned with Skill 9 of scientific-problem-selection is running?**

The meta-framework in Anthropic's bio-research plugin covers this in its Living Documents Protocol, a maintenance schedule for the planning documents.

Every month, update the Decision Tree (Skill 5), log adversities and your responses (Skill 6), note new papers or competition, and adjust the timeline if needed.

Every quarter, review the Risk Matrix (Skill 2) and mark the assumptions that have been tested. Reassess impact (Skill 3) to see whether the evaluation has changed. Check that the Parameter Strategy (Skill 4) is still optimal, and update the Integrated Plan (Skill 8) so that it stays current.